# Troubleshooting: `web_fetch_20250910` does not reach a URL, or returns no citations

This entry covers the web fetch tool (`type: "web_fetch_20250910"`, `name: "web_fetch"`) in Claude Messages API requests.

**A link returned by one of your client tools is not fetchable.** Look first at `url_sources.client_tool_results` on the web fetch entry, which determines whose results among the client tools add fetchable URLs. Read its `type`:

- With `{"type": "none"}`, no client tool result contributes. Switching to `{"type": "all"}` lets all of them contribute.
- With `"only"`, results count just for the tools named in the `tools` array, so confirm that your tool is listed.
- With `"except"`, every result counts other than those of the listed tools, so confirm that your tool is absent from the list.

For `"only"` and `"except"`, each list item must be an object holding `type: "tool_reference"` and a `name`, and the names are client tool names from the request's `tools[]`. In this fragment, results from a client tool called `scan_inbox` are excluded and all other client tool results contribute:

```json
{
  "client_tool_results": {
    "type": "except",
    "tools": [{"type": "tool_reference", "name": "scan_inbox"}]
  }
}
```

**The source settings look right, but the URL is still out of reach.** Compare its domain with the two optional string arrays on the entry. `blocked_domains` names domains to block fetching from, and `allowed_domains` names the domains to allow fetching from.

**The page was fetched, but no citations appear.** Citations for fetched documents are off by default on this tool. They are configured through the optional `citations` field.